The address mcp.ailawyer.pro is the destination of the one connector shown in a legal plugin's listing on the Claude marketplace. That plugin covers legal research, contract analysis, agreement drafting and workspace management, and it bundles the connector together with its skills. Both the connector pointing at mcp.ailawyer.pro and the plugin containing it are named AI Lawyer.